A quality manager keeps her procedures, supplier emails and nightly spreadsheet exports in the company's office suite. She wants Claude to draw on all three when she writes up nonconformances.

If that suite is Microsoft 365, the Claude for Manufacturing plugin supports it as one of four connectors, meaning links between Claude and an outside system. The plugin's `known-systems.md` reference gives a single setup step: "Enable the Microsoft 365 connector in Claude's connector settings." The connector covers documents, mail and the export folder, which matches her three needs.

The same reference lists Microsoft 365 as an Anthropic connector that is read-only by default, with write access as an admin opt-in and no Teams write path. Enabling it falls to her or whoever owns the connection, because the plugin never attempts a connection on anyone's behalf.